The clinical-trial-protocol-skill, part of the anthropics/life-sciences GitHub repository, strongly recommends professional consultation. It names three kinds of specialists to consult before proceeding with clinical study planning: clinical trial experts, biostatisticians and regulatory affairs specialists. The reason it gives is that clinical trial protocols are "complex, high-stakes documents requiring expertise across multiple disciplines", and it calls the consultation essential.